**Catching a wrong direction early in a long annual report**

Redirecting Claude is easier after an executive summary than after 40 finished pages. A nonprofit whose annual report spans multiple programs can create review points by splitting the work. Claude first analyzes the data and writes the executive summary with key metrics, which the user checks. Program outcome sections with visualizations come next, and the financial overview and forward-looking goals are added last. This incremental approach to complex reports is called staged development.